A small team running a hiking-log app has tried its Claude-account login with a handful of testers and now wants the public to use it. With Sign in with Claude (in beta), the way to open an OAuth app to any Claude user is to publish it for Anthropic's review from the Claude Console.

The developer begins by saving unsaved changes on each of the app's tabs, because the Console refuses to publish while any remain. She clicks **Submit for review** on the app's page, which opens a dialog box. If it shows **Prove your domain**, she completes that DNS check. If it shows **Include your connectors**, she decides whether to submit connectors along with the app's review. If a checkbox to accept terms appears, she selects it. A second click on **Submit for review**, inside the dialog box, sends the app.